Marcus attached a slow logging script to Claude Code and noticed it ran dozens of times during one request, when he had expected it once. He needs to know how often each trigger point comes around.

Hooks in Claude Code are user-defined handlers that run on lifecycle events, and those events fall into three cadences. `SessionStart` and `SessionEnd` are per session. `UserPromptSubmit`, `Stop`, `StopFailure` and `Interrupt` are per turn. `PreToolUse` and `PostToolUse` fire around every tool call inside the agentic loop, which explains the repeated runs, since Marcus had chosen `PostToolUse`.

For logging by turn he should move the script to a per-turn event such as `Stop`, and for logging by session to `SessionEnd`. One exception matters if he keeps counting tool calls: `EndConversation` calls skip both `PreToolUse` and `PostToolUse`, so they will not appear in that count.